Fast mode in Claude Code can be switched on or off in the middle of a session, even at a moment when Claude is busy with a task. The switch is the `/fast` command, written as `/fast on` or `/fast off` when you want to state the direction. Scripts and other non-interactive runs that use `-p` have only limited access to it.